**Q: The key details I get back include something like sk-ant-api03-R2D...igAA. Is that the key itself?**

No, that is a partially redacted hint, not the full key. The Claude API's `APIKey` object, which endpoints such as Disable API Key return, carries it in the `partial_key_hint` field:

```json
"partial_key_hint": "sk-ant-api03-R2D...igAA"
```

In this example the start and end are visible and the middle is replaced by `...`. The field's type is string or `null`, so not every key object has a hint. If you display it in a list of keys, allow for the `null` case.